A brewery's production tracker uses a plain Python HTTP client to message a Claude Managed Agents session, and its agent activity never lines up with the tracker's own traces. Without the Anthropic SDK, you connect the two by copying the active OpenTelemetry span's context into the request headers, for example when creating a session or sending a user message. The Claude API reads that context from the W3C `traceparent` header.

```python
import os
import httpx2
from opentelemetry.trace.propagation.tracecontext import TraceContextTextMapPropagator

headers = {
    "x-api-key": os.environ["ANTHROPIC_API_KEY"],
    "anthropic-version": "2026-10-21",
    "anthropic-beta": "managed-agents-2026-04-01",
    "content-type": "application/json",
}
TraceContextTextMapPropagator().inject(headers)

httpx2.post(
    f"https://api.anthropic.com/v1/sessions/{os.environ['SESSION_ID']}/events",
    headers=headers,
    json={
        "events": [
            {
                "type": "user.message",
                "content": [{"type": "text", "text": "Summarize the open issues"}],
            },
        ],
    },
)
```

Run this while your own span is active, and keep the `managed-agents-2026-04-01` beta header. When the sampled flag in `traceparent` is off, the API emits no spans for the request.